Under the pull-based model of Claude ticket routing, your own code initiates the work. It follows a given schedule, and at each scheduled run it pulls the latest tickets from the support ticket system. Routing happens at pull time, when the tickets are fetched. The model stands opposite the push-based one, in which the ticket system triggers your routing service by sending it a webhook event.